Teams on Amazon Bedrock could keep the older `computer_20251124` tool with Claude Opus 5.5 and Claude Sonnet 5.5, but that allowance does not carry over to Claude Opus 5.6 or Claude Sonnet 5.6. With either 5.6 model, earlier computer use tools produce a 400, Bedrock included. The form to send for desktop control is `computer_toolset_20260801`, known as the computer toolset.